**Adding external tools to Claude Code**

When a Claude Code setup is missing an external tool or an integration, the gap isn't one of knowledge. Skills address knowledge, by adding task-specific instructions to a conversation when a request matches them. External tools and integrations are a separate category altogether, and the customization option that provides them is the MCP server.